**Q: Twelve of my 5,000 batched Claude requests errored. To be safe, should I throw everything out and rerun the lot?**

There's no need. In the Message Batches API, which processes a group of Messages requests asynchronously, each request is handled independently. One request's failure has no effect on how the others are processed, so the remaining results aren't compromised by those twelve.

Keep what succeeded and resend only the failures. That is your application's job: monitor the batch's processing status regularly, and implement retry logic for failed requests. Each `errored` result includes error information, and its `custom_id`, the unique identifier you gave the request, tells you which input to send again.